`cma-dispatcher serve` runs the loop that dispatches Claude Managed Agents work items to Kubernetes sandbox pods, and plain `cma-dispatcher` with no subcommand does the same. At startup it requires that `work/stats` succeed for the environment named in `ANTHROPIC_ENVIRONMENT_ID` at the address in `ANTHROPIC_BASE_URL`. If that request does not succeed, the process exits non-zero. It never retries against another host.